Two conditions must hold before Claude Code can fetch a plugin marketplace through SSH: the connection cannot stop to request a passphrase, and `known_hosts` must already contain the server. When the repository address is correct but the clone ends in `SSH authentication failed`, these are the conditions to verify. Retry adding or updating the marketplace once a prompt-free test connection works, and the test to run in your terminal is `ssh -T git@<host>`.